`prefix_mismatch_behavior` and `input_transformations` both belong to the prefix check in Claude API preserved thinking. That check recomputes a record of the top-level `system` prompt, the `tools` and the messages preceding a `thinking` block, then requires a match with what the block's `signature` recorded. Preserved thinking covers Claude Fable 5.2, Mythos 5.2, Fable 5.1, Mythos 5.1, Opus 5.5+, Sonnet 5.5+ and Haiku 5.5. The result of the check varies by model, so one model's outcome should not be assumed for another.